Any new value works for `tunnel.tokenVersion`: changing this Helm value and applying the change restarts the pods of a Claude Enterprise MCP tunnel install. Use it when a secrets tool writes the connect token into the Secret, a setup in which you keep the existing Secret. Have the tool write the new token and confirm that the Secret holds it before you change the value. Afterward, wait until no old pod is left and each new pod is Ready (connected to Anthropic).